A sewing-pattern shop has a Go script that turns measurements into cutting instructions with Claude. Its author once picked `option.WithConfigQuiet` to keep a credential warning out of the terminal, and after upgrading finds the option marked as deprecated.

Go SDK v1 logged a warning when a client had competing credentials, for example `option.WithAPIKey` together with `option.WithProfile`. `option.WithConfigQuiet` existed to suppress it. In Go SDK v2 that warning is gone, so the option does what `option.WithConfig` does. Replace it with `option.WithConfig`.

Competing credentials didn't become harmless. Two credential options passed to `anthropic.NewClient` now make every request from that client fail. A separate warning also remains: with no credential option, the SDK logs once when `ANTHROPIC_API_KEY` and `ANTHROPIC_AUTH_TOKEN` are both set.